Before an agent on a self-hosted Claude Managed Agents server can clone from GitHub or another Git host, that host has to be allowed, since sessions are limited to hosts you approve. You make two decisions: which hosts are reachable and which branches accept pushes. Record the hosts under `git.allowed_hostnames` and the branches under `git.allowed_push_refs` in the settings file, then apply the change. This YAML allows GitHub and pushes under `agent/`:

```yaml
git:
  allowed_hostnames:
    - github.com
  allowed_push_refs:
    - refs/heads/agent/
```